Activity Feed pages and local session transcripts (sessions on users' machines) are the two Compliance API datasets to export when a legal-hold or audit horizon exceeds 6 years. Anthropic retains Activity Feed records for 6 years, and local transcripts have the same period by default, so the API cannot be relied on for either beyond that point. Write both to your own archive as you ingest them.